**Q: Our Python service is fully synchronous. Must we rewrite it around `AsyncAnthropic` or `@beta_async_tool` before we can use async tools on the Claude Messages API?**

No. The names are similar, but the async tools feature is unrelated to async functions in your code, such as Python's `@beta_async_tool` and `AsyncAnthropic`. Adopting them doesn't make a tool call async, and the feature isn't built on them.

Async tools are a matter of what the conversation contains. You declare the wait tool in `tools`, answer a slow call right away with a `tool_result` block that has `status: "running"`, and send another `tool_result` block for that call when the work is done. Your service does need some way to run the job, keep track of it and send the result later.